`RuntimeDirectory` and `RuntimeDirectoryMode` are the systemd settings for a spiffe-helper service on a VM or bare-metal host that federates Idira Secure Workload Access (SWA) to the Claude API:

```text
RuntimeDirectory=swa-agent/anthropic
RuntimeDirectoryMode=0700
```

They handle creating `cert_dir`, where the JWT-SVID identity token is written, each time the service starts. This is necessary because `cert_dir` is a tmpfs directory, chosen to keep the token off disk, and a reboot clears tmpfs. The service runs `spiffe-helper -config helper.conf` as the same user as the workload.